# Briefing: Data Coverage of Windsor.ai for Organic Traffic

**Subject.** Windsor.ai for Organic Traffic, a plugin for Claude. The coverage below is what its marketplace listing states.

**Google organic search.** From Google Search Console, the listing says users can see clicks, impressions, click-through rate (CTR) and position, broken out by query and by page. It names branded and non-branded queries as well. Clicks from Google's generative AI features are included, and the listing identifies those features as AI Overviews, AI Mode and Discover.

**On-site traffic.** From Google Analytics 4 (GA4), the listing describes sessions, engagement and key events by landing page, for traffic that arrives from organic search and from AI assistants.

**Bing.** Bing search performance comes from Bing Webmaster Tools.

**Rankings and backlinks.** Keyword rankings and backlinks come from tools that include Semrush, Ahrefs and SE Ranking.

**Skills that reach this data.** Two of the plugin's skills cover more than one data source for reporting:

- `seo-tools` reads search engine optimization (SEO) tool and webmaster data through Windsor.ai. It covers rankings, keywords, backlinks and competitors from Semrush, Ahrefs, SE Ranking and Serpstat, along with Bing Webmaster Tools search performance and PageSpeed Insights data.
- `organic-traffic-insights` reports, ranks, compares and trends organic search and website traffic. The sources it works across include Google Search Console, GA4, Google Business Profile, Bing Webmaster Tools, PageSpeed Insights and Semrush.